Meeting notes, project briefs and research write-ups are among the jobs that one Claude marketplace plugin is recommended for. So are client updates, team announcements, and daily standups and status updates. The final recommended use is the AI handoff, in which work passes between Claude, ChatGPT and other assistants. All of these suggestions come from the listing for Jetpost, a shared-inbox plugin.